**`/rewind` and linked files**

`/rewind` is a Claude Code slash command that can restore or delete files at the paths it tracks. Claude Code 2.1.216 narrowed what it touches: the command no longer restores or deletes files through symlinks or hard links found at tracked paths. It leaves those paths alone and reports how many paths it skipped, so the user sees a count of what was not changed.